"Can you trust what AI tells you?" is a 5-minute Claude Academy video that names two ways in which AI answers go wrong. The first is hallucination and the second is sycophancy. The tutorial presents this pair alongside its view that trust is a dial and not a switch, and together with guidance on setting your own level of scrutiny.